**Q: I heard a domestic workers' group made its own AI assistant on top of Claude. Is that true?**

A: Yes. The National Domestic Workers Alliance (NDWA), which represents nannies, house cleaners, and home care workers, built an AI support tool called Ask Aya on Claude. The tool is governed by the workers it serves. NDWA's purpose in building it was to put decades of organizing and rights knowledge in front of domestic workers at the moment they need it. Anthropic discussed the project in a Q&A with three NDWA leaders: Co-founder and President Ai-jen Poo, Chief Strategy and Impact Officer Alistair Stephenson, and senior director of product Laura Liibbe.